**Output keys of the `Edit` tool (Python Agent SDK)**

The `Edit` tool in the Claude Agent SDK for Python reports its result with camelCase keys. `filePath` names the edited file, `oldString` is the replaced text, and `newString` is the text that replaced it. `originalFile` holds the contents before the edit, or None. `replaceAll` says whether all occurrences were replaced, and `userModified` says whether the user changed the proposed edit before accepting it.

```python
"filePath": str,
"oldString": str,
"newString": str,
"originalFile": str | None,
"userModified": bool,
"replaceAll": bool,
```